**How to limit and observe the Code tab on a third-party Claude Desktop deployment**

These steps are for administrators of third-party (3P) deployments and use controls released in July 2026.

**1. Keep the Browser pane on localhost.** Claude Desktop v1.22209.0 (2026-07-16) added `disableBrowserExternalNavigation`. It belongs in Claude Code's `managed-settings.json`:

```json
{
  "disableBrowserExternalNavigation": true
}
```

With the value `true`, the Code tab's Browser pane is limited to localhost for users and for Claude alike. Local dev servers and file previews continue to work as before.

**2. Review the allowed workspace folders policy for remote work.** The same release extended this policy to Code sessions that run on SSH hosts. For those sessions, the policy is evaluated against the folders on the remote host. If developers keep their repositories on an SSH host, check that the policy covers the folders on that machine.

**3. Decide whether to export traces.** Version v1.22209.0 also introduced `otlpTracesEnabled`, labeled beta. It added OpenTelemetry traces from Code sessions and Cowork tasks to what is exported to your configured collector.

**4. Confirm the telemetry state if a bootstrap server delivers your configuration.** In v1.24012.0 (2026-07-21), telemetry on bootstrap-server deployments changed to default to disabled until the server explicitly enables it, a default that had earlier covered only FedRAMP hosts. Enable telemetry from the server if you want it on. To switch off error and usage reporting, use bootstrap configuration, which gained that ability in the same release.